**I rewrote my system prompt, started a fresh Claude message thread with the old history, and got a 400 saying "bound to a different conversation". Why?**

Your history most likely still contains thinking blocks. On a model with preserved thinking, changing `system` or `tools` invalidates the conversation's existing `thinking` and `redacted_thinking` blocks. Sending them in the new thread's create request can trigger that 400 error.

Strip both block types from the earlier messages before you create the new message thread (a beta feature of the Claude API). Keep those old blocks out of any later replay as well, meaning the full-conversation create request you send when a thread can't be continued. The trade-off is that the model answers without that earlier reasoning.